Kenji's manager has asked him to build a server and a matching client using an open standard that colleagues keep calling MCP. He builds on Claude with Amazon Bedrock and so far has only half-finished notes from hallway conversations.

MCP stands for Model Context Protocol, and the Claude Academy course "Claude with Amazon Bedrock" has a part with that name. After introducing MCP, it covers MCP clients, project setup, defining tools with MCP, the server inspector and implementing a client. It continues with defining resources, accessing resources, defining prompts and prompts in the client.

Kenji can take these lessons in order, from project setup through tools, resources and prompts. Before moving on, he can use the MCP review lesson and the quiz on the Model Context Protocol.